Where does tool configuration belong in Claude Managed Agents, on the agent or on the session? It belongs on the agent. A session needs an agent that already exists, and the request that creates that agent is the one describing its tools (beta header `managed-agents-2026-04-01`). A session may replace them for its own run alone by using `agent_with_overrides`. In the body posted to `https://api.anthropic.com/v1/agents`, the top-level array holding this configuration is `tools`, a sibling of `name` and `model`.

```json
{
  "name": "Test Runner",
  "model": "claude-opus-5-6",
  "tools": [
    {
      "type": "agent_toolset_20260401",
      "default_config": { "enabled": true, "permission_policy": { "type": "auto" } },
      "configs": [
        { "name": "web_fetch", "enabled": false },
        { "name": "web_search", "enabled": false }
      ]
    }
  ]
}
```